**Q: New to this. If I ask Claude Sheets for a hiring budget, what do I get, and how would I know what Claude changed later?**

You get a working spreadsheet. Claude Sheets, launched by Anthropic in beta on November 10, 2026, is a spreadsheet that Claude builds and edits with you. Claude can generate tabs, formulas, formatting, and drop-downs, often from just a prompt, and a hiring budget or a campaign tracker are the two examples Anthropic gives. For later changes, Claude edits in the cells themselves and outlines each new edit so you can track what changed. Sheets can be shared with your team as well, which lets you and Claude work on them together.